MagicSchool, an AI copilot for K-12 educators and students that uses Claude, earned a 93% privacy rating from Common Sense Media. Anthropic's case study of the company says that this rating significantly outperforms other AI platforms and presents it as recognition of MagicSchool's commitment to privacy and responsible AI use. Founder Adeel Khan emphasized, "We take this very, very seriously."